**How a risky action can slip through, or a harmless one get stopped, in Claude Code**

Ambiguous user intent is one situation in which a risky action may pass Claude Code's automated review. Another is when Claude lacks enough context about the user's environment to recognize that an action might add risk. The opposite mistake happens occasionally too, with a benign action being blocked. Anthropic listed these caveats for the classifier in auto mode, launched March 24, 2026 for Claude Sonnet 4.6 and Opus 4.6, and said it would continue to improve the experience over time.